Students in a debate club practice against an app built on Claude Opus 5.5, and this month's motion is about how AI companies release their models. The coach asks the app's developer for a first-hand document showing what Anthropic decided about putting this model into use. So far the developer has collected only blog commentary.

The Claude Opus 5.5 system card is the primary document for that request. It has two subjects. One is the model's safety evaluations, and the other is the deployment decisions for the model, which is the part the coach wants. A reader who thinks of a system card as test results alone would miss that second half.

The developer adds this link to the app's reading list: https://www.anthropic.com/claude-opus-5-5-system-card. She labels it with the version, Claude Opus 5.5, a model released on September 22, 2026.